**I had a lot of work in the old Claude Science desktop app. Will it carry over, and how do I show results to my labmates?**

That depends on whether your Team or Enterprise organization has **Chat and Cowork unified** on. The standalone app has closed, and Claude Science (beta) now runs inside Claude. With the unified setting, you can resume standalone-app work from the point where you stopped, and you give teammates access by sharing a link to your analysis. If your organization uses Claude Science in Cowork only, you download your files from the standalone app's work and begin a new task with them. Sharing in that setup means sending teammates the files themselves.